Word (.docx) support in Claude runs in both directions: Claude can analyze Word documents and produce outputs in the same format. This matters for legal work, where documents typically need to stay in .docx for redlining (marking up edits) and collaboration. Deliverables from Claude therefore slot directly into an existing workflow, with no conversion step.